**How to take a web page from audit to report with the Accessfy Accessibility Checker**

Accessfy Accessibility Checker – WCAG 2.2, a plugin in the Claude marketplace, includes slash commands that each handle one part of accessibility work. The sequence below is one way to combine four of them on a single web page. What each command does is given as the plugin's listing describes it.

1. **Check the page with `/audit`.** This command examines a web page or an HTML file for WCAG 2.2 problems with Accessfy. The scan is done at level AAA, and the result covers the score, the gate level, the POUR principles, the standards and the findings, meaning the individual problems detected.

2. **Follow a screen reader with `/sr`.** This command shows how a screen reader moves through the page. It covers announcements, Tab order, keyboard traps and unnamed fields.

3. **Correct a finding with `/fix`.** Open the relevant file in your editor first, because the command fixes an Accessfy finding in the file that is open there. It works from the element evidence taken from the page.

4. **Save the results with `/report`.** An Accessfy accessibility report for a page or an HTML file can be saved in six formats: HTML, PDF, Excel, SARIF, Markdown or JSON.